One way Anthropic guards the Claude API against fraud and abuse is to give accounts with little track record lower starting limits than the standard tiers provide. An organization that is new, or that has used the API only a little, may be treated this way, and its limits go up automatically as usage history accumulates. The usage tier that carries these reduced starting limits is the Evaluation tier.